# On-call runbook: which session events deserve a page

This runbook covers services built on Claude Managed Agents (beta). A session reports its state through events, and most of them need no human.

**Do not page on normal work.** `session.status_running` says the agent is actively processing. `session.thread_status_running` says a thread began executing, and every session emits it for its primary thread, so seeing it does not prove that several agents are involved.

**Do not page on a reschedule.** After a transient error the platform retries by itself. It announces a session-level retry with `session.status_rescheduled` and a thread-level retry with `session.thread_status_rescheduled`.

**Read before paging on an error.** `session.error` reports a problem during processing. Its typed `error` object contains a `retry_status`, which belongs in the alert text.

**Find the cause before paging on termination.** `session.status_terminated` has two possible causes: an unrecoverable error, or archiving. `session.thread_status_terminated` means that the thread takes no further input. Its causes include archiving and an unrecoverable error, and an advisor thread also terminates when its consultation is over.

**Send idle events to whoever supplies input.** `session.status_idle` and `session.thread_status_idle` both mean the agent is waiting for input. Each carries a `stop_reason`, and for the session event it tells why the agent stopped.

**Check the spelling for your channel.** Webhook event types have their own list, and some names differ from those on the session event stream:

| Alert is fed by | Idle session appears as |
| --- | --- |
| Session event stream | `session.status_idle` |
| Webhook subscription | `session.status_idled` |

A rule copied from a stream consumer into a webhook consumer will miss the idle notification until the string is changed.